**I'm about to paste a fresh `tunnel:` block at the bottom of `values.yaml` so our Claude Enterprise MCP tunnel uses the images we rebuilt with the forward proxy's CA. Sound right?**

Reuse the `gateway` and `tunnel` keys that are already in the file. For Helm, the rebuilt `tunnel-gateway` image goes under `gateway.image`, and the rebuilt `tunnel-client` image goes under `tunnel.client.image`. Each takes a `repository` and a `digest`:

```yaml
gateway:
  image:
    repository: registry.example.corp/tunnel-gateway
    digest: <digest>
tunnel:
  client:
    image:
      repository: registry.example.corp/tunnel-client
      digest: <digest>
```

Fill in the entry for each image that you actually built. Afterward, render the chart and confirm that the images in the output carry your digests.